# Side by Side: A Session With a File and a Session With a Vault

Claude Managed Agents sessions can carry optional attachments. These two beta TypeScript calls to `client.beta.sessions.create` show one kind each.

```typescript
import fs from "fs";

const file = await client.beta.files.upload({
  file: fs.createReadStream("data.csv"),
});

const withFile = await client.beta.sessions.create({
  agent: { type: "agent", id: agent.id, version: agent.version },
  environment_id: environment.id,
  async_tools: { type: "enabled" },
  resources: [{ type: "file", file_id: file.id, mount_path: "/data.csv" }],
});

const withVault = await client.beta.sessions.create({
  agent: agent.id,
  environment_id: environment.id,
  async_tools: { type: "enabled" },
  vault_ids: [vault.id],
});
```

Both calls pass `agent`, `environment_id: environment.id` and `async_tools: { type: "enabled" }`. They differ in what they attach.

| | `resources` | `vault_ids` |
|---|---|---|
| Purpose | Mounts uploaded files | Attaches vaults that hold MCP server credentials |
| Element shown | An object with `type`, `file_id` and `mount_path` | A vault ID |
| Source of the ID | The result of `client.beta.files.upload` | The vault object, as `vault.id` |

For the first call, the upload has to run before the session is created, and a Node read stream is a valid value for its `file` parameter.

For the second call, the array form means that one session is not limited to one vault. The vault supplies only part of an MCP connection. The server's URL is declared on the agent, in an `mcp_servers` entry with `type: "url"`, `name` and `url`, and that entry contains no auth.